**Drafting escalation rules for on-call. Which Compliance API local session 503s go to Anthropic, and what do we attach?**

Escalate any of the four conditions (index unavailable, captured content unavailable, retention overrides not evaluated, session tags unreadable) once it recurs across runs. Send it to your Anthropic representative and include the `request-id` response header.

One case has an extra condition. If the "Captured content" 503 comes from an organization with a customer-managed encryption key, check the key in your key management service first. The error persists while the key is disabled, revoked, destroyed, or unreachable, so escalate only if it continues while the key is usable.

For a service-wide incident, have on-call check status.anthropic.com.